# Thinking, effort, and speed in the Claude lineup

Claude models have offered two ways of reasoning before an answer. In *extended thinking*, the manual mode of earlier models, a developer sets `budget_tokens` by hand. In *adaptive thinking*, the model decides how much to think, and the developer steers that decision with the effort parameter. Claude Sonnet 5.6 uses adaptive thinking and keeps it always on, so effort is the control for depth.

A request that leaves effort unset gets the model's default, and the defaults on the Claude API are not uniform.

| Model | Thinking | Default effort | Comparative latency |
| :-- | :-- | :-- | :-- |
| Claude Fable 5.2 | Adaptive (always on) | `high` | Moderate |
| Claude Opus 5.6 | Adaptive (always on) | `medium` | Moderate |
| Claude Sonnet 5.6 | Adaptive (always on) | `medium` | Fast |
| Claude Haiku 5.5 | Adaptive | `medium` | Fastest |

Two entries stand apart. Claude Fable 5.2 alone starts at `high`, and Claude Haiku 5.5 alone lacks the "always on" qualifier.

The latency column is a ranking within the current lineup and carries no timing figure. How long a real request takes depends on the length of the prompt, the length of the output, and the thinking effort. A side-by-side timing of Claude Fable 5.2 and Claude Sonnet 5.6 with effort unset therefore compares `high` with `medium`, not only one model with another.

Price separates the ends of the table as well. Claude Haiku 5.5 starts from $0.10 input and $0.50 output per million tokens, Claude Sonnet 5.6 costs $2 and $10, and Claude Fable 5.2 costs $8 and $40. Haiku 5.5 and Fable 5.2 both have a reliable knowledge cutoff of June 2026, earlier than the October 2026 cutoff of Sonnet 5.6.